Call closure is a condition that applications running custom tools for Claude Managed Agents (beta) must account for alongside permissions. A custom tool call, emitted as an `agent.custom_tool_use` event, may close in the gap between being issued and being executed by your code. An interrupt to the session is one example of a cause. The correct handling is to skip such a call instead of running the tool, even when its `evaluated_permission` was `allow`.